**Comparison: shared plan features and the Compliance API**

Anthropic's announcement of August 20, 2025 covered two kinds of oversight for organizations that use Claude. One is a set of features included in both business plans. The other is the Compliance API, which was introduced that day and presented for Enterprise organizations.

| | Shared plan features | Compliance API |
|---|---|---|
| Offered to | Both Team and Enterprise plans | Enterprise organizations |
| What it consists of | Granular spend caps, self-serve seat management, Claude Code usage analytics | Real-time programmatic access to Claude usage data and customer content |
| Who uses it | Admins | Compliance teams and administrators |
| Stated aim | Visibility and management capabilities | Better observability, auditing and governance, and help in meeting regulatory requirements |

The shared features deal with how much is spent, who holds a seat, and how Claude Code, Anthropic's coding agent, is being used.

The Compliance API addresses a different task. It stands in for manual exports and periodic reviews by giving access in real time and through code. With that access, compliance teams can build continuous monitoring and automated policy enforcement systems. Administrators can do three further things with it:

- integrate Claude data into the compliance dashboards they already have
- flag potential issues automatically
- manage data retention through selective deletion

Anthropic directed organizations that wanted to learn more about the Compliance API to its sales team.